**Breaking changes that no signature reveals**

A client library can break its users without altering a single function signature, because programs may depend on what happens at runtime. Contributors to the Anthropic SDK for Rust must treat such a change as breaking, although no check sees it. They also have to give users an off switch for any new implicit behavior, and a disabled feature must leave requests, responses and errors exactly as before. The anthropic-sdk-rust CLAUDE.md sums up the principle as "Runtime behavior is the contract."